A product manager at a developer-tools company wants her product to go past reporting bugs and hand users a finished code change. Her engineers warn that this means building a whole system for running an AI coder, and she looks for a company that skipped that step.

Sentry, the software monitoring platform, did. Its AI debugging agent, Seer, already used Claude to identify root causes. According to Anthropic's case study, Sentry then used Claude Managed Agents, a suite of composable APIs for building and deploying cloud-hosted agents at scale, to build end-to-end automation from bug detection to a merge-ready pull request. It did so without building a custom agent runtime from scratch.

Seer produces the diagnosis, and a Claude agent running on Managed Agents plans the solution, implements the change and creates the pull request.